On small projects, Gareth's agent starts instantly. On a customer's huge JavaScript repository it hangs for ages, crawling through dependency folders and build output while looking for instruction files.

His startup scan implements discovery for Agent Skills, the open standard in which a skill is a subdirectory containing a file named exactly `SKILL.md`. Three practical rules keep such a scan under control:

- Skip directories that won't contain skills, such as `.git/` and `node_modules/`.
- Optionally respect `.gitignore` to avoid scanning build artifacts.
- Set reasonable bounds, for example a max depth of 4-6 levels and a max of 2000 directories, to prevent runaway scanning in large directory trees.

Gareth excludes `.git/` and `node_modules/` first, then adds depth and directory limits. The numbers are example values, and honoring `.gitignore` is his choice.